`server/discover` serves as a version probe on the STDIO transport under SEP-2575, the Model Context Protocol (MCP) proposal created on 2025-06-18 (status Final). On STDIO, a client cannot rely on a per-request error to detect which version the server speaks. A client that supports both a new stateless version, which needs no initialization, and a legacy version that requires `initialize` SHOULD therefore send `server/discover` first to determine which one to use.